The Claude API, Claude Models on Google Cloud (Anthropic managed), Claude Models on Google Cloud (Google managed), and Microsoft Foundry (hosted on Anthropic) share one model list for async tools, the Messages API feature that keeps a slow tool call open while the conversation continues. The list has 14 models: Claude Fable 5.2, Fable 5.1, and Fable 5; Claude Mythos 5.2, Mythos 5.1, and Mythos 5; Claude Opus 5.6, Opus 5.5, Opus 5, and Opus 4.8; Claude Sonnet 5.6, Sonnet 5.5, and Sonnet 5; and Claude Haiku 5.5.